An independent lawyer advises a bakery chain, a design studio and a trucking firm. She moves among their contract work during the day and wants a separate place for each engagement, along with a way to set which one she is working on.

For multi-client practitioners like her, the Commercial Legal plugin for Claude includes matter-workspace, a component that manages matter workspaces. A matter is a single piece of client work. The component has five actions: new, list, switch, close and detach, with detach marked as practice-level.

The marketplace listing says to use it when a multi-client practitioner needs to create a matter, switch the active matter, list matters or archive a matter. She could create a matter for the trucking firm's contract, list her matters, switch the active one to the design studio's, and archive a finished one.